Office work often moves from an email to a document, then to a spreadsheet and a slide deck. Anthropic's answer to this "window shuffle" is a single conversation with Claude that keeps its context as the work passes from Outlook into Word, on to Excel, and finally to PowerPoint. Anthropic's claim is that after one thing is changed, each open file catches up. The product that puts Claude inside these four apps is called Claude for Microsoft 365.